**Q: Where do I switch on programmatic access for a Claude Platform MCP tunnel? I want the setup tooling to create the tunnel, so I never see the creation screen.**

Programmatic access lets the tunnel's setup component authenticate through Workload Identity Federation, and there are two ways to enable it. People who create the tunnel in the Claude Console turn on **Set up programmatic access** during creation. In your case, with the setup component creating the tunnel, go to the Console's Workload identity page at `platform.claude.com/keys/workload-identity` and create the federation rule there directly.

Whichever route you take, write down two values: the federation rule ID, which looks like `fdrl_...`, and your organization ID. MCP tunnels are a research preview feature, so your access request comes first.